The address `mcp.makebox.ai` is the one that the AI Agents for GoHighLevel plugin connects to. This MakeBox plugin, found in the Claude plugin marketplace, helps users manage their GoHighLevel chat, phone and studio AI agents, and the component inside it that makes the connection is a connector named Makebox Ghl.